**Requesting a journal entry by type and period**

To ask Anthropic's finance plugin for a journal entry, a user supplies two things: the kind of entry and the accounting period. Five kinds are accepted (`ap-accrual`, `fixed-assets`, `prepaid`, `payroll`, `revenue`), and a period can be written in forms such as `2024-12`, `2024-Q4` or `2024`. A payroll entry for `2024-12` would be requested as:

```
/je payroll 2024-12
```

This follows the `/je <type> <period>` usage given by the plugin's `journal-entry` skill in the anthropics/knowledge-work-plugins repository.